"Modify" and "covered work" are two definitions in the GNU General Public License version 3. To modify a work means to copy from or adapt all or part of it in a fashion requiring copyright permission, other than making an exact copy. A covered work is either the unmodified Program or a work based on the Program, where "the Program" means any copyrightable work licensed under the license.